**A market-research assistant that reads private reports and the internet**

An analyst tool on the Claude Messages API feeds Claude excerpts from purchased industry reports and also lets it look up today's news online. While the tool used only the reports, the team could run it with citations off for every excerpt or on for every excerpt. After live lookups are switched on in the same request, only one choice remains: each excerpt needs citations turned on. This comes from the rule that enabling the web search tool makes citations mandatory on all `search_result` blocks.

```json
{
  "type": "search_result",
  "source": "https://reports.company.com/q3-market",
  "title": "Q3 Market Report",
  "content": [{ "type": "text", "text": "Demand rose in the third quarter." }],
  "citations": { "enabled": true }
}
```